In a hurry between calls, product manager Hana selects the team's saved booking request in Claude Code and hits Enter right away. Her line reads:

```plaintext
/mcp__rooms__book_team_meeting
```

She worries that Claude will now reserve a room on some random day. That doesn't happen. The saved request is an MCP prompt, a message offered by an MCP server, and it has a required argument called `day`. In the MCP Python SDK, an argument is required when its function parameter has no default value. When a person leaves out such an argument, Claude Code doesn't run the prompt and replies that the argument, here `day`, is missing. Hana fixes it by typing the date after the prompt's full name:

```plaintext
/mcp__rooms__book_team_meeting 2027-03-01
```